Setting up a new hire's workstation, an IT administrator named Rashid has been asked to make sure a git helper will work on day one. He needs a checklist of what must be in place first.

For the Commit Commands plugin from the Claude marketplace, the listing gives three requirements. Git must be installed and configured. The repository needs a remote origin configured, `origin` being the remote copy of the project that changes are pushed to. Creating pull requests adds one more condition: the GitHub CLI, run as `gh`, must be authenticated. Rashid writes the third item separately on his checklist, since it applies to pull request creation, the step that the plugin's `/commit-push-pr` command performs after committing and pushing to a feature branch.